**Worked example: looking for low immune infiltration in lung adenocarcinoma**

An immuno-oncology researcher wants to find patients who might be resistant to immunotherapy. She has connected the Owkin connector in Claude, which provides Pathology Explorer, Owkin's AI agent for H&E slides from the TCGA database (Research Use Only). Her opening prompt is:

```
I'm looking for Lung Adenocarcinoma patients that might be resistant to immunotherapy. Are there cases with low immune infiltration in the TCGA cohort?
```

This is patient stratification, meaning the identification of patient subgroups. Pathology Explorer supports it by profiling 6 distinct cell types, among them understudied populations like neutrophils and eosinophils, and by analyzing spatial organization to characterize tumor micro-environment structures beyond simple counts.

Several spatial features bear on her question:

- `density_{cell_type}_in_{region}` measures a cell type's density inside the tumor, the tumor core or the tumor core stroma.
- `area_{region}` reports how much area each of those regions has in the slide.
- `average_co_occurrence_{cell_type}_{cell_type2}_rad_20.0um` is the average co-occurrence of two cell types' nuclei within a 20-micrometer radius. It exists only for a selection of biologically relevant cell-cell interactions.
- `tils_diffusivity` quantifies the diffusivity of tumor-infiltrating lymphocytes for the slide.

To build confidence in the model output, she can then look at the tissue itself, since Claude retrieves whole-slide images directly within the chat interface. A request of that kind names a feature and a cohort, as in this one for a different study:

```
Find the slide the most enriched in eosinophils from cohort TCGA_BRCA and plot it.
```